A skill can reach Claude Code as a plugin delivered by Claude Desktop, and it can have an alias and a display name. Claude Code 2.1.283 extended its skill deny rules to cover those cases. Blocking a skill that Claude Desktop delivers as a plugin is now also done by this rule:

```
Skill(anthropic-skills:<name>)
```

Matching on alias and display name applies to denies written as:

```
Skill(skill:<name>)
```